Before committing Claude's edits, you may want to read each modified file and ask for a fix on one exact line. The Claude desktop app's Code tab supports this: a comment placed on a line is read by Claude, which then revises the change. To get there, look for the small indicator like `+12 -1` that shows up once files have been edited, and click it. What opens is Claude Code Desktop's diff view.